Two friends set up claude.ai/code on the same evening. Noor, on a Max plan, connected GitHub and was ready to go. Ben, using his company's Team plan, landed on a form titled **Create your first cloud environment** and thought he had done something wrong.

He had not. In Claude Code, a cloud environment is the saved configuration that controls what network access Claude has during cloud sessions and what runs when a session starts. Pro, Max, and Ultra users get an environment named **Default** automatically, which explains Noor's experience. On Team and Enterprise plans, claude.ai/code creates **Default** for you in some organizations, and otherwise the form may appear. Ben should keep the prefilled name and network access, then click **Create & finish**, which creates the **Default** environment.